`ZOOM_REDIRECT_URI` stores the authorization callback URL for a Zoom REST API integration. The environment variables reference in the rest-api skill of the Zoom plugin for Claude, part of Anthropic's knowledge-work-plugins repository, lists this `.env` key as required in User OAuth mode. Its value is found at Zoom Marketplace -> OAuth redirect/allow list. The same reference notes that user-level integrations need the authorization code flow along with this key.